Long sessions in a tabletop campaign planner on Claude Fable 5.1 get tidied by a cleanup job that removes some old turns and merges others. Afterwards the Claude API's diagnosis header gives the pattern `unknown`, and the developer wonders what to search for.

In preserved thinking, which verifies replayed `thinking` blocks against an unchanged history, `unknown` with kind `blocks_removed` or `blocks_replaced` means a shortening that the API doesn't name more specifically, or several edits at once. Comparing the two requests shows which messages were removed or replaced.

The fix is the one for truncation or compaction. The options are server-side compaction or context editing; simple compaction, which replays a summary plus the new turn and nothing older; on-demand compaction under the `compact-2026-09-04` beta; or keeping the recent turns while giving up their thinking, through `drop_block` or a deterministic, recorded strip, never mid tool-round.